**Making `confirm` fail closed**

A `confirm` approval callable for the beta computer toolset (Claude Python and TypeScript SDKs) that prompts only for a fixed list of tools lets everything else through, even tools you implement later. Reverse the logic to fail closed. Automatically approve just the four tools that leave the desktop unaffected, `screenshot`, `zoom`, `cursor_position` and `wait`, and ask about the rest. In this Python version, `ask_user` is your own prompt function.

```python
from anthropic.tools.computer import BetaComputerConfirmContext

NO_EFFECT = {"screenshot", "zoom", "cursor_position", "wait"}

def confirm(context: BetaComputerConfirmContext) -> bool:
    if context.member in NO_EFFECT:
        return True
    return ask_user(f'Allow the "{context.member}" tool?')
```